**What to say after a wait with nothing new**

Your application left Claude's `wait` call unanswered for 45 whole seconds, a job is still going, and no output is ready. The fitting `content` is `No news. The wait ended after 45 seconds.` Had you answered without holding, the number would be `0`. Use `A result arrived.` when the message includes a late result (output for an earlier call, running or final), and `No call is running.` when it includes none and leaves nothing running. These strings are Anthropic's recommended wait answer wording for Claude API async tools, on models that support them. The API doesn't verify them.